**My server updates a live feed on its own schedule, with no tool to trigger it. If I load test notifications with the MCP Inspector, will the delivery numbers tell me the full end-to-end cost?**

No, and that's worth knowing before you read the results. Using `--load-subscribe` without naming a tool gives a passive fan-out run: the Inspector calls nothing and simply listens for `--load-duration`.

```bash
mcp-inspector --cli https://example.com/mcp --method tools/call --load \
  --load-subscribe feed://live --load-subscribers 50 --load-duration 30
```

With no triggering call to start the clock, each update's delivery latency is counted from when the first subscriber received it. The figures therefore show how spread out delivery is across the 50 subscribers, not the absolute cost of the fan-out. To time from a call's start, pair `--load-subscribe` with a tool or scenario that updates the resource.